**Is a reward of 0.0 a failed tau2-bench smoke test?**

An `Average Reward` of 0.0 does not mean that the one-task tau2-bench smoke test failed. The figure comes out as 0.0 or 1.0 according to which task is drawn, and `TAU_BENCH_SETUP.md` in Anthropic's "Picking the Right Model" workshop accepts both. Two outcomes alone signal a problem: an error that ends the process, or missing metrics output. The test passes on a clean exit together with the printed panel titled `Agent Performance Metrics`.